**Giving Claude conversations more room when many connectors are active**

With 10 or more active connectors (Claude's links to outside services), it's worth changing how they load so that conversations have more room. The mode to consider in that case is On demand. Most people are well served by Auto, which is selected by default. The choice between these modes is made in Claude's Tool access setting, reached by typing "/" or clicking the chat's "+" button, then going to "Connectors" and "Tool access."